`assignPhoneNumberToZoomRoom` is the Zoom Phone API operation that assigns phone numbers to a Zoom Room, by POST. Its counterpart, `UnassignPhoneNumberFromZoomRoom`, written with a capital U, removes a phone number from the room by DELETE and has `{phoneNumberId}` in its path alongside `{roomId}`. The pair is listed under the Zoom Rooms tag in the Phone reference of the Zoom plugin's rest-api skill, in anthropics/knowledge-work-plugins.

```
POST   /phone/rooms/{roomId}/phone_numbers
DELETE /phone/rooms/{roomId}/phone_numbers/{phoneNumberId}
```